A startup founder wants to work out how to rebuild her company's onboarding flow. The question branches into several directions at once, and earlier attempts produced long notes in which verified findings were mixed with guesses.

The Baton plugin for Claude Code has a skill for starting this kind of work, `baton-plan`, intended for large or multi-direction tasks. It sets an order of operations for Claude. The goal is fixed first. Then Claude runs up to two parallel research rounds, approaching the problem from several angles; two is the upper limit. Facts that have sources are kept separate from open questions as the plan is built. For the founder, that separation means she can tell which parts of the onboarding plan rest on sourced findings and which still need an answer.